**Worked example: placing a deadline in a renewal-tracker urgency band**

The renewal-tracker skill, part of the commercial-legal plugin in Anthropic's claude-for-legal repository, reports upcoming contract deadlines in its Mode 2. The default window is the next 90 days. Each deadline is measured as `cancel_by_effective - today`, where `cancel_by_effective` is the last business day on which notice is effective. The bands are red for 0–13 days (today included), orange for 14–44 days and yellow for 45–89 days.

Take the skill's sample register entry:

```yaml
- counterparty: "Acme SaaS Inc."
  cancel_by_effective: 2026-04-16
```

| Report run on | Days left | Result |
|---|---|---|
| 2026-01-16 | 90 | Outside the default window |
| 2026-01-17 | 89 | Yellow |
| 2026-03-02 | 45 | Yellow |
| 2026-03-03 | 44 | Orange |
| 2026-04-02 | 14 | Orange |
| 2026-04-03 | 13 | Red |

At 90 days or more, Acme appears only if the user passed `--horizon` beyond 90. No row has two results, because the bands are half-open intervals: days 14, 45 and 90 each belong to one band. The skill warns that an off-by-one error here would drop the most urgent items into a less urgent bucket.

Once banded, Acme gets a row in that band's table, which has columns for counterparty, cancel-by date, renewal date, annual dollar value, owner and notes. Recommended actions follow the tables. One asks the business owner whether to keep the contract. Another applies where pricing is uncapped, as Acme's is in the sample entry: get a quote from an alternative vendor before leverage is lost.

Should the window hold more than about 10 renewals, or should the user ask, Claude is to offer a dashboard with counts by urgency tier, a cancel-by timeline, and a sortable register of counterparty, renewal date, annual dollar value and owner.